**My message text starts with `@username`, and `ant` treats it as a file. I wrapped the argument in shell single quotes, so shouldn't that already make it literal?**

Shell quoting isn't what counts. `ant`, the Claude API CLI, reads a leading `@` as a file reference in a stdin document or in a structured flag value such as `--message`. To send it as text you escape it, and the right escape follows the quotes used in the YAML or JSON itself:

- In YAML or JSON with double quotes, write `"\\@username"`, with two backslashes.
- In YAML with single quotes or no quotes, write `\@username`, with one backslash.

Look at how the value is quoted inside the document or flag value, whatever surrounds it in the shell.